A batch of parts has failed inspection, and the quality engineer suspects the supplier. She wants to trace how her write-up of the defect travels onward in Claude for Manufacturing, the plugin in anthropics/claude-plugins-official, first to the investigation of its cause and then toward purchasing.

Two handoff contracts carry it. These are files in `shared/contracts/` that define what one skill emits and another consumes. The first, `ncr.md` (the nonconformance record), passes from `ncr-writeup` to `root-cause-capa` and is used in chains 2 and 5, two of the plugin's numbered skill sequences. The second, `supplier-caused-flag.md`, passes from `root-cause-capa` to `supplier-quote-request` and belongs to chain 5. The flag therefore comes from the root-cause skill, not from the initial write-up.